**I'm collecting CA fingerprints for our Claude Enterprise MCP tunnel. We have a few installs, one is shut down, and two live on the same cluster. Can I skip the stopped one and check the cluster once?**

Include all of them. The list of certificate authorities (CAs) in use must cover every install of the tunnel, including stopped installs and any that share a cluster or host. On Helm, print each fingerprint using that install's own name and cluster context. On Docker Compose, use each install's own deployment directory. A host that you added to an existing deployment uses its first host's CA. With the full list in hand, compare it with **Certificates** on the tunnel's page.